Upgrading an MCP tunnel in Claude Enterprise to a new release proceeds in this order:

1. Verify the release.
2. Rebuild any images that you built yourself.
3. Prepare the release, for Helm or for Docker Compose.
4. Apply the change.
5. Test the tunnel with a tool call.

The sequence is repeated for each install of the tunnel stack, and files stay as they are until step 1 has passed.